**Can Claude handle long jobs at an investment firm, or only quick questions?**

It can handle longer jobs. According to Anthropic's guide "The AI investment firm," in its chapter on the buy side, Claude takes on longer tasks as an agent when someone gives it a goal. The guide's two examples are the overnight earnings run and a due-diligence questionnaire. While Claude works across files and the browser, it shows each step it takes. The guide adds that Claude can run tasks on a schedule.